The Zoom plugin's macOS Video SDK skill gives a testing note for developers of Zoom Video SDK macOS apps: "Validate entitlement and privacy prompts on clean machines." The same skill lists audio, video and screen permissions and entitlement checks among its prerequisites for such an app. It is part of the partner-built Zoom plugin for Claude, found in the anthropics/knowledge-work-plugins repository on GitHub at `partner-built/zoom-plugin/skills/video-sdk/macos/macos.md`.